# Self-test: which `~/.claude/` paths are free to delete?

Claude Code stores application data under `~/.claude/`. For each group, decide what a manual deletion costs before reading the answer.

**1. `todos/`, `statsig/`, `logs/`, `image-cache/`**

Nothing is lost. All four are legacy directories, and current versions of Claude Code don't write to them.

**2. `cache/changelog.md` and `policy-limits.json`**

Nothing is lost here either. The first is the cached changelog shown by `/release-notes`, and it is refreshed in the background. The second caches feature policy settings for your organization, is present only for some account types, and refreshes automatically.

**3. `remote-settings.json`**

You lose the cached copy of your organization's server-managed settings. Claude Code fetches it again on its next start.

**4. `debug/`, `plans/`, `shell-snapshots/`**

Removing these takes away nothing user-facing.

**5. `paste-cache/`**

Despite the word "cache", this deletion has a cost: prompts you recall later no longer have their pasted text.

**6. `uploads/`**

Past Remote Control sessions point to attachments by path, and those attachments are gone once the directory is removed.

**7. `session-env/`**

Hooks are scripts that Claude Code runs at specific points in a session, and they can save environment variables through `CLAUDE_ENV_FILE`. Deleting this directory loses the variables saved for each session.

Groups 1, 2, and 4 cost nothing you would notice, group 3 is restored at the next startup, and groups 5 through 7 remove content that earlier sessions or prompts relied on.